The no-PHI record is the second requirement for Enterprise Frontier Safeguards (EFS) access, alongside accepting the terms. It is Anthropic's record that your organization doesn't process protected health information (PHI), and it rules out HIPAA readiness for the organization. For the beta on Claude Platform on AWS, follow the Verification Portal's prompts if it asks about PHI, and otherwise ask your Anthropic account team to add the record. A company with both a Business Associate Agreement and Legacy Zero Data Retention uses a new organization and doesn't confirm its current one.